Type annotations are mandatory in a 3D-printing troubleshooter's codebase, and the developer has been labelling the conversation as a list of plain dicts and the reply as `Any`.

The tool uses message threads, a Messages API beta (`message-threads-2026-08-12`) that lets later requests send only new messages, and it sends `thread` itself with `claude-opus-5-6`. In the Python SDK, the types for this code come from `anthropic.types.beta`:

```python
import anthropic
from anthropic.types.beta import BetaMessage, BetaMessageParam

client = anthropic.Anthropic()
history: list[BetaMessageParam] = []
previous_id: str | None = None


def send(new_messages: list[BetaMessageParam]) -> BetaMessage:
    ...
```

`BetaMessageParam` describes what you send: the entries in your own copy of the conversation and each turn's new messages. `BetaMessage` describes the reply from `client.beta.messages.create`, the object whose `id`, `content` and `stop_reason` the function reads after each turn.